**Q: I already have a normal OAuth token for my Zoom app, so I can just reuse it for Scribe transcription requests, correct?**

No, that assumption matches a known mistake. The Scribe Transcription Pipeline use case in the partner-built Zoom plugin for Claude (anthropics/knowledge-work-plugins) lists the wrong credential type, Build JWT versus a normal OAuth token, as a common failure point. In the plugin's minimal flow for Zoom AI Services Scribe, the credential is a Build JWT: you generate it right after identifying the input file or storage prefix, and before choosing fast or batch mode and submitting the request. When a Scribe call fails, check which of the two credential types you sent.